Three signs turn a routine reconnect into a real problem for an MCP tunnel in Claude Enterprise: an `attempt` value that keeps climbing, every connection down for over 1 minute, or a pod that's no longer Ready. Any of them calls for the tunnel client's `doctor` command. Otherwise no action is needed, because Anthropic may close connections whenever it has to, the client reconnects itself, and another open connection carries new requests. The log records this as `relay disconnected, reconnecting`, where `relay` means Anthropic's tunnel endpoints.